Anthropic's published tool schemas for the Claude API (`bash`, `text_editor`, `memory`, `computer`, `browser`) are trained-in. Claude was optimized on thousands of successful trajectories that use those exact tool signatures. Compared with a custom tool that does the same thing, the model calls them more reliably and recovers from errors more gracefully. The advantage applies to shell commands, file edits, scratchpad memory, and desktop or browser control; the application still executes the operations.